# Annotated listing: a train-departure tool loop in Rust

This program uses the beta Anthropic Rust SDK and `Model::ClaudeOpus5_6` to answer a question with a tool, a function that Claude can ask the application to run.

```rust
// cargo add anthropic schemars serde --features anthropic/schemars,serde/derive
#[derive(serde::Deserialize, schemars::JsonSchema)] // (1)
struct NextTrain {
    /// The station to depart from
    station: String, // (2)
}

let tool = Tool::for_type::<NextTrain>("next_train").description("Find the next departure");
let mut params = MessageCreateParams::builder()
    .model(Model::ClaudeOpus5_6)
    .max_tokens(1024)
    .add_tool(tool) // (3)
    .messages([MessageParam::user("When is the next train from Lyon?")])
    .build();
let mut reply = client.messages().create(&params).await?;

while reply.stop_reason == Some(StopReason::ToolUse) { // (4)
    let results = reply
        .tool_uses()
        .map(|call| {
            let NextTrain { station } = call.parse_input()?; // (5)
            Ok(call.result(format!("14:05 from {station}")))
        })
        .collect::<anthropic::Result<Vec<_>>>()?;
    params = params
        .add_message(reply)
        .add_message(MessageParam::user(results)); // (6)
    reply = client.messages().create(&params).await?;
}
println!("{}", reply.text()); // (7)
```

1. The input type carries two derives, as do types passed to `parse::<T>()` for structured outputs. The `cargo add` line supplies both crates and the needed features.
2. `schemars` reads the field and its doc comment to produce the tool's JSON schema, so nobody writes that schema by hand.
3. `Tool::for_type` creates the tool from the type and a name, and `add_tool()` attaches it to the parameters.
4. The loop continues for as long as the reply stopped to use a tool.
5. `tool_uses()` yields each tool call in the reply. `parse_input()` turns a call's input into `NextTrain`, and `call.result()` makes the result for that call. `collect` gathers the results into a vector.
6. Claude's reply is appended first, and the results follow as a user message before the request is sent again.
7. Once the loop ends, `text()` returns the final answer.